# The Standard Workbook of the datapack-builder Skill

A data pack is an Excel workbook that organizes a company's financial and operating information for investment committee review. The datapack-builder skill, part of the Investment Banking plugin in Anthropic's financial-services GitHub repository, instructs Claude to build every data pack on the same eight-tab layout unless it is explicitly told to use another:

1. Executive Summary
2. Historical Financials (Income Statement)
3. Balance Sheet
4. Cash Flow Statement
5. Operating Metrics
6. Property/Segment Performance (if applicable)
7. Market Analysis
8. Investment Highlights

The first and last tabs are both summaries, with different jobs. The Executive Summary is a single page meant for busy executives. It describes the business model in 2-3 sentences, lists 3-5 bullet points of key investment highlights, and carries a financial snapshot table of Revenue, EBITDA (earnings before interest, taxes, depreciation and amortization) and Growth for the last 3 years plus projections. A transaction overview appears if applicable, and key metrics are displayed prominently.

Investment Highlights closes the workbook with a narrative of the investment thesis. It covers competitive strengths, growth opportunities and strategic initiatives, risk factors with mitigation strategies, and management's assessment and track record, along with a summary of the thesis. The skill asks for clear headers, bullet points and concise paragraphs there.

Only the sixth tab is conditional. Property/Segment Performance is included if applicable, and it breaks results down by business unit, property or segment. It holds revenue and profitability by segment, key metrics by location or product, segment-specific KPIs (key performance indicators) and a comparative performance analysis. Revenue and EBITDA on that tab follow the formatting of the financial tabs, while operational metrics use number format.